An analyst platform researches thousands of companies overnight. The developer has been firing one synchronous request after another, believing that web search cannot run in bulk jobs.

Batch processing on the Claude API works with every server tool, meaning the tools that Anthropic executes, such as web search and web fetch. Inside a batch, the server-side agentic loop that runs the tool calls operates as it does for synchronous requests, and the number of iterations allowed per turn is higher.

A limit still exists. When the loop hits it, that response finishes with `stop_reason: "pause_turn"`. The job should check the stop reason of each result and, for a paused one, submit a follow-up request that includes the returned content so the turn can continue. If the request enables Resumable Messages, a beta feature, the continuation goes in a later batch together with a resumption token.